**What breaks on a future GKE version if I never record `v1beta1` on the Agent Sandbox CRDs for self-hosted Claude Managed Agents?**

Later GKE versions refuse new sandboxes. Prevent that by setting `storedVersions` on all four custom resource definitions (CRDs), once for the cluster:

```bash
kubectl patch crd sandboxes.agents.x-k8s.io --subresource=status \
  --type=merge -p '{"status":{"storedVersions":["v1beta1"]}}'
kubectl patch crd sandboxclaims.extensions.agents.x-k8s.io --subresource=status \
  --type=merge -p '{"status":{"storedVersions":["v1beta1"]}}'
kubectl patch crd sandboxtemplates.extensions.agents.x-k8s.io --subresource=status \
  --type=merge -p '{"status":{"storedVersions":["v1beta1"]}}'
kubectl patch crd sandboxwarmpools.extensions.agents.x-k8s.io --subresource=status \
  --type=merge -p '{"status":{"storedVersions":["v1beta1"]}}'
```

Run these only after every object is stored as `v1beta1`. Kubernetes doesn't check that for you, and after `v1alpha1` is gone, a missed object can't be read or deleted.